A procurement portal with no API can still be operated through its web pages, and so can a CRM that sits behind single sign-on or a support tool full of tickets awaiting triage. Claude can move through such a system, retrieve what the task calls for, and take the actions that the user would take. For vendor portals and customer systems like these, the product to use is Claude in Chrome. Signing in remains the user's job, because Claude can't do it for them.